**The worker's environment is visible to the agent**

The environment variables of a worker in a self-hosted Claude Managed Agents (beta) sandbox are readable by the commands that the agent runs. Keep the set you pass in small. The environment key (`ANTHROPIC_ENVIRONMENT_KEY`) is the credential to exclude: it opens every session in the environment, far more than one sandbox needs. A launcher therefore names the variables it forwards individually instead of handing over its whole environment, and the worker authenticates with the work item's per-session secret.